Tomás teaches a programming workshop and wants the shortest TypeScript script that sends one question to Claude through Google Cloud and prints the answer, so students can confirm their setup works.

The `@anthropic-ai/google-cloud-sdk` package, for Claude Models on Google Cloud (Anthropic managed), does this in a few lines. He imports `AnthropicGoogleCloud`, builds a client with the GCP project id and a workspace id, calls `client.messages.create` with a model, a token limit and a user message, and reads the reply from `message.content`:

```ts
import { AnthropicGoogleCloud } from '@anthropic-ai/google-cloud-sdk';

const client = new AnthropicGoogleCloud({
  project: 'my-gcp-project',
  workspaceId: 'wrkspc_...',
});

const message = await client.messages.create({
  model: 'claude-haiku-5-5',
  max_tokens: 1024,
  messages: [{ role: 'user', content: 'Hello, Claude!' }],
});

console.log(message.content);
```

Each student swaps in their own project and workspace id. Requests authenticate with a Google bearer token.